**Q: Why does Anthropic's product-legal plugin bother interviewing me and reading my old launch reviews? Isn't legal risk roughly the same everywhere?**

The plugin's `cold-start-interview` skill, in anthropics/claude-for-legal, starts from the opposite premise: "Product counsel is company-specific in a way other legal practices aren't." It gives two examples. Something that counts as a launch blocker at a fintech is only an FYI at an ad-tech company. And one feature can be high-risk for a company under a consent decree while being routine for a company the FTC has never heard of.

On that premise, the interview learns your company's risk calibration from your actual launch review docs: where you blocked, where you waved through, and what you spent time on.